**Q: Prerequisite and next-step standards for ELA in `k12-lesson-differentiation`: where do they come from?**

They come from knowledge of Common Core (CCSS) vertical alignment, not from a tool call. The Learning Commons Knowledge Graph tool `find_standards_progression_from_standard` returns no data for ELA standards, so Anthropic's `k12-lesson-differentiation` skill tells Claude not to call it. Claude instead draws the prerequisite and forward standards from vertical alignment within the standard's strand, such as the parallel standard in the prior grade and the parallel standard in the next grade. The teacher plan then carries a footer note, where [strand] stands for the ELA strand in question: "Standard text retrieved from the Learning Commons KG. Prerequisite and forward standard grounding reflects CCSS [strand] vertical alignment."